# Worked example: three members and one new set of group settings

A Claude Enterprise organization is still in `organization` mode and is preparing per-group Claude Code managed settings through the Claude Code Managed Settings API (beta). One RBAC Group, Core, already has settings. The administrator now writes settings for a second group, Data.

**First attempt.** The administrator pastes an ID that does not belong to any of the organization's groups into `POST /v1/organizations/claude_code/managed_settings/rbac_groups/{rbac_group_id}`. The API returns HTTP 404, and `error.details.error_code` reads `rbac_group_not_found`.

**Second attempt.** With the correct ID the call returns 200 and a `BetaClaudeCodeRBACGroupManagedSettings` object. Its `type` is `claude_code_rbac_group_managed_settings`, and it carries `rbac_group_id`, `settings`, `created_at`, `updated_at` and `rbac_group_status`, here `{"type": "active"}`.

**The order.** Data's settings are new, so Data joins the end of `rbac_group_order`, behind Core. Had the administrator replaced Core's settings instead, Core would have kept its place.

**After the switch to `rbac_groups` mode.** The administrator switches modes without setting default settings.

- Ana belongs only to Data, so no earlier group's settings stand in front of Data's for her.
- Ben belongs to both groups. He has the settings of Core, the earlier group, until Data is moved up.
- Chloe belongs to neither group and receives no settings. Because groups already had settings, the switch did not copy the organization settings into the default settings.

To cover Chloe, the administrator needed to set the default settings before switching modes.